A data table can become a bar chart, and a list of bullets can become a process flow, without leaving PowerPoint. Typing "Create a bar chart from this data table," "Add a pie chart showing market share breakdown," or "Convert these bullet points into a process flow" produces a native visual that remains editable. The add-in that builds these charts and diagrams is Claude for PowerPoint.